# Troubleshooting: null values in Compliance API settings updates

**Symptom.** A `claude_user_settings_updated` activity from the Claude Compliance API (`GET /v1/compliance/activities`) has an entry in `updates` with a value that is null or missing.

**Cause.** What an empty value means depends on the setting that the entry describes.

*MCP tools (`mcp_tools_enabled`), with `organization_id` null.* This is expected every time. The feed records that the MCP tools setting changed but returns null for both `previous_value` and `current_value`, which would otherwise be maps of booleans.

*MCP tools, with `organization_id` set.* Values can still be null or absent, and a map that is present may cover only the tools that changed. Because this one setting spans every organization the user belongs to, some changes are logged without values.

*Memory (the `EnabledSaffron` object).* The entry reports that the user's own memory setting changed in the organization that the event names. An empty value says that the user's stored settings do not decide the matter, so the default applies. The organization's settings can keep memory off whatever the entry shows.

*Past-chat search (`past_chat_search_enabled`).* This setting lets Claude search and reference the user's past chats. Null or missing means that neither on nor off is stored for the named organization and a default applies. The feature can remain unavailable there regardless.

*PR Steward (`claude_code_pr_steward_enabled`).* PR Steward lets Claude look after the user's pull requests, and its values are optional booleans or null. An empty `previous_value` shows that the user had saved no setting, so the organization's setting was in effect.

**Fix.** Keep null distinct from `false` in storage and display, and interpret it separately for each setting.